Tomasz, a freelance-turned-staff product designer, found that he could no longer edit his saved brand template from Settings. His workaround was to open a chat and tell Claude to swap the accent color in the template for him.

That route is closed too. The template is a design system in Claude Desktop on third-party (3P), meaning brand and style files that Claude follows when creating designs and slides. In Claude Desktop 20.10192.0 or later, Claude can normally change a design system that a user added on the computer. His administrator, however, set `artifactsDesignSystemsEnabled` to `false`, and while design systems are off, Claude can't change a design system either.

For the edit to be possible, the administrator must stop setting the key to `false`; design systems are on when it is unset. The key itself requires Claude Desktop 19.9903.0 or later.